**How can I stop Claude Opus 5 from announcing trivial self-corrections without hiding the mistakes that matter?**

Give it a threshold. Claude Opus 5 narrates corrections to things it said earlier more than prior models do, and in a user-facing product that can be unwelcome. Tie the narration to impact on the user:

```text
Only correct an earlier statement when the error would change the user's code, conclusions, or decisions. State corrections plainly and briefly, then continue the task. For slips that change nothing for the user, make the fix and move on without noting it.
```

Under this instruction, consequential errors get a short and plain mention, while harmless slips are fixed with no comment.